The bucket listing is still empty. A developer building a knitting-pattern generator saved her storage choice for a Claude Platform workspace, sent a few harmless prompts, and refreshed right away.

With Enterprise Frontier Safeguards (EFS, in beta), new objects show up only once the bucket selection takes effect. They land under `slab/` or `safeguards-data/slab/` in the bucket chosen under **Sealed Safety Data storage**, which holds prompts, responses, and model reasoning encrypted in Anthropic's format that her team can't read.

No other workspace uses her bucket, so the first new object is a real signal. She keeps to test requests with no sensitive data until 10 minutes after it arrives. A shared bucket would be different: objects from another workspace that already sends data there wouldn't show that her change took effect, and she would ask her Anthropic account team before sending real traffic.